**Q: How should a lawsuit payout be treated when normalizing earnings with datapack-builder?**

It depends on whether the payout stands alone. The datapack-builder skill, part of the investment-banking plugin in Anthropic's financial-services repository, adds a legal settlement back to EBITDA only if it is a truly isolated incident. Reaching that judgment involves assessing recurrence risk, which the skill frames as one settlement versus a pattern of litigation. The nature of the settlement must be documented, and the analysis should consider whether such costs are simply the normal course of business for the company.